**Which supporting files does trade-study-report pull in, and at what point?**

The trade-study-report skill in the Claude for Manufacturing plugin loads four reference files, each tied to steps of its workflow:

- `reference/matrix-and-scoring.md` serves Steps 1 to 3: validating the matrix, citing scores, normalization and criterion direction (whether lower or higher is better).
- `reference/sensitivity-analysis.md` serves Step 4. It is always loaded, before ranking is presented as final.
- `reference/decision-memo.md` serves Steps 5 to 7: constraint compliance, the memo and the comparison table.
- `../../shared/contracts/variant-manifest.md` is loaded at Step 2, for reading scores from a generated or hand-authored manifest.

The first three paths sit under the skill's own `reference/` folder, while the variant manifest contract comes from the plugin's `shared` folder.